# Briefing for the reviewing attorney: reading a trademark triage memo

**Subject:** output of the `infringement-triage` skill, ip-legal plugin, Anthropic's claude-for-legal repository

**What the memo will not do.** The skill states that it never concludes on a subjective legal threshold. Expect flagged factors and their direction, with the judgment left to you.

**Check for the provisional tag.** A memo whose reviewer note and finding blocks read `[PROVISIONAL]` was run after the user said "provisional" instead of configuring a practice profile. It rests on generic assumptions: US jurisdiction, lawyer role, middle risk appetite and no playbook, so the analysis was done in full and not matched to a position list. Such a memo ends with a note that begins "That was a generic run against default assumptions" and recommends `/ip-legal:cold-start-interview`.

**Check what could be cited.** The skill has Claude look at the profile's available integrations. CourtListener and Solve Intelligence each affect whether the triage can cite case law, prior rulings or prior art.

**Three confusion factors with defined inputs.** The strength of the senior mark, meaning the mark of the party claiming infringement, is graded in one of five categories: fanciful, arbitrary, suggestive, descriptive with secondary meaning, or generic. Intent is assessed from evidence of copying, knock-off trade dress or a near-miss mark. Actual confusion draws on any available evidence, with surveys, misdirected inquiries and social media given as examples.

**Dilution vocabulary.** Where the memo addresses dilution, it separates two harms. Tarnishment is harm to reputation, while blurring is harm to distinctiveness. Four defenses are on the skill's list: non-commercial use, fair use, news reporting and comparative advertising.